Tribe AI's Brand Voice plugin for Claude Cowork, through its brand-voice-enforcement skill, lists ignoring the audience as a common enforcement mistake. The skill observes that the same brand voice can sound very different to a CTO versus a VP of Sales. It assigns that difference to tone flexes, which are adjustments of formality, energy and technical depth made for the context while the voice itself stays constant.